Without a connected project tracker, chat tool, meeting transcription service or knowledge base, Claude has no context to pull for a status report, so the user has to supply it. Recent accomplishments since the previous update, present risks or blockers, key decisions taken or still pending, and upcoming work are the four inputs requested. That fallback is written into the stakeholder-update skill of Anthropic's Product Management plugin.